Suppose a pull request to the anthropics/anthropic-sdk-python repository gives several methods the same new support. The expected test work is spread across what already exists: each affected method has one of its current tests extended. A fresh test file that covers everything over again is the approach to avoid. This guidance is part of the testing rules in the repository's `CLAUDE.md` file.